In Anthropic's Python SDK, `client.beta.messages.tool_runner` creates the tool runner, a helper that executes a developer's tools when Claude calls them, handles the request/response cycle and manages conversation state. The tool runner is in beta on every Claude model. A request to `claude-opus-5-6` gets the beta feature, and so does a request to `claude-haiku-5-5` or `claude-sonnet-4-6`. No model has a generally available version.

```python
runner = client.beta.messages.tool_runner(
    model="claude-opus-5-6",
    max_tokens=1024,
    tools=[calculate_sum],
    messages=[{"role": "user", "content": "What is 15 + 27?"}],
)
```

Here `client` is an `anthropic.Anthropic()` instance, and `calculate_sum` is a tool defined with the `@beta_tool` decorator.